A support-operations engineer at a fitness-app company retires a Slack channel after every product launch and wants a short Python script to delete Claude's settings, sessions, and memory for it.

The Claude Tag API, in beta for Claude Enterprise organizations only, offers this as channel removal. The Python SDK sample needs an Enterprise Admin API key in the `ANTHROPIC_API_KEY` environment variable. The engineer passes the channel's `slch_` ID to the delete method:

```python
import anthropic

client = anthropic.Anthropic()

deleted = client.beta.organization.claude_tag.slack_channels.delete(
    "slch_011CZkZmRt4vNq8sHbYw2KdX"
)

print(deleted.slack_channel_id)
```

The returned object's `slack_channel_id` holds the ID of the removed channel, which the script prints. The API usually refuses a removal while Claude is on, so the engineer first sets the channel's `enabled` setting to `false`. Removal can't be undone, but it leaves the Slack channel and its messages unchanged.